Does your app pin Anthropic's certificates? If so, those pins needed a review after December 18, 2026. A second group with work to do was anyone running a client or proxy on TLS 1.2 with no P-384, who had to enable TLS 1.3 (the recommended choice) or P-384. For most other clients, nothing needed to change. Both tasks came from one announcement that day: the Transport Layer Security (TLS) certificates of claude.ai, the Claude Console, and the Claude API were switching to P-384 keys.